**Adding a weather tool to my existing streaming code**

*My Python script already streams plain text from Claude with `client.messages.stream`. What has to change so it can use a tool?*

Keep the same helper and add `tools`, plus `tool_choice` as in this request. The tool's `input_schema` is an object with one required string property:

```python
client = anthropic.Anthropic()

tools = [
    {
        "name": "get_weather",
        "description": "Get the current weather in a given location",
        "input_schema": {
            "type": "object",
            "properties": {"location": {"type": "string"}},
            "required": ["location"],
        },
    }
]

with client.messages.stream(
    model="claude-opus-5",
    max_tokens=1024,
    tools=tools,
    tool_choice={"type": "any"},
    messages=[
        {"role": "user", "content": "What is the weather like in San Francisco?"}
    ],
) as stream:
    for text in stream.text_stream:
        print(text, end="", flush=True)
```

This loop prints the response text. The tool's arguments travel in a `tool_use` block as `input_json_delta` fragments. Run the tool only when the stop reason is `tool_use`.